**We use an IP allowlist and send cluster egress through a forward proxy. Anything to do before installing the MCP tunnel stack?**

Yes, three things for a Claude Enterprise MCP tunnel.

First, the allowlist: an Owner has to add the egress address of the deployment or of its forward proxy.

Second, the firewall: it must allow DNS, plus outbound connections on TCP 443 to the hostnames that MCP tunnels require.

Third, the order of work: set up the forward proxy for the tunnel stack before you go on to the install. You can skip that step if you already did it for this install, or if you're following the "Add a host" procedure, which copies the first host's files.